**How a register row is keyed**

When a second run handles a nonconformance report (NCR) that already has a row in the claude-for-manufacturing quality register, the existing entry is overwritten. Rows are stored as `ArtifactData` documents in `ncrs`, and the document key is built from the site, an underscore and the NCR reference, following the pattern `<site>_<ncr_ref>`. Site Fairview with NCR-2026-0141 gives `Fairview_NCR-2026-0141`. In Anthropic's quality register record contract, the required field holding this value is `record_key`.